**I sell houses and I've got a phone full of property photos and a few walkthrough clips. Is there anything in Claude that can turn those into a video I can post?**

Yes. Just Listed, a plugin in the Claude marketplace, makes a real estate listing video from your photos and clips directly in Claude. The finished video has smooth camera moves, music, a title and your agent card. It also has a voiceover, which can come from a recording you made yourself or from a script you supply. One thing to know before you use it: every video that Just Listed makes carries a small tag reading "Made with Just Listed".